Three days into improving a Claude-powered workout planner, a developer keeps her progress on sticky notes: the current round, the best score so far, and which cases are reserved for scoring. The hill-climbing workflow in the Claude API skill (`/claude-api hillclimb`), which changes an app and reruns a fixed eval round after round, stores all of this on disk so the loop survives interruption. The file is `_state.json`, in a working directory that defaults to `.claude/hillclimb/<flow>/`, and it holds both loop state and report config:

```json
{ "current_round": 2, "reps": 2,
  "goal": {"target": "pass", "direction": "higher", "hold": ["cost_usd"]},
  "approve_each_round": false,
  "best": {"round": 1, "test_score": 0.70},
  "train_ids": ["case_01"], "test_ids": ["case_17"] }
```

It can also carry `harness_paths`, `harness_sha`, `metrics`, `perf_fields` and `prices`. Only the split ids are required, and `best.round` counts from 0, the baseline.